Lena, a mobile app developer, wants her plugin to stop Claude Code from writing to locations that climb out of a folder, and to keep it away from her environment settings file.

The hook-development skill in Anthropic's plugin-dev toolkit recommends a path safety check in a command hook, a bash script run on a Claude Code event. The script reads `.tool_input.file_path` from the hook's JSON input with `jq`, then denies paths containing `..` (path traversal) or `.env` (sensitive files). Each denial goes to stderr with exit code 2, a blocking error.

```bash
input=$(cat)
file_path=$(echo "$input" | jq -r '.tool_input.file_path')

if [[ "$file_path" == *".."* ]]; then
  echo '{"decision": "deny", "reason": "Path traversal detected"}' >&2
  exit 2
fi

if [[ "$file_path" == *".env"* ]]; then
  echo '{"decision": "deny", "reason": "Sensitive file"}' >&2
  exit 2
fi
```

Complete versions are in the skill's `examples/validate-write.sh` and `examples/validate-bash.sh`.